`CreateMessageRequestParams` defines the parameters of the Model Context Protocol (MCP) `sampling/createMessage` request, through which a server asks the client to sample an LLM. Only `messages` and `maxTokens` are required; the other eight fields are optional. The type is deprecated as of protocol version 2026-07-28 (SEP-2577).

```ts
interface CreateMessageRequestParams {
  messages: SamplingMessage[];
  modelPreferences?: ModelPreferences;
  systemPrompt?: string;
  includeContext?: "none" | "thisServer" | "allServers";
  temperature?: number;
  maxTokens: number;
  stopSequences?: string[];
  metadata?: JSONObject;
  tools?: Tool[];
  toolChoice?: ToolChoice;
}
```